**Re-running the effort sweep on your own evals**

The effort sweep, a comparison of effort levels that control how deeply the model thinks, is repeated when moving from Claude Fable 5.1 to Claude Fable 5.2. Run it on your own evals, and establish fresh baselines for cost and latency. A separate review covers what you carry over: system prompts, skills and other instructions that were designed for earlier models need checking before they're relied on with Claude Fable 5.2.